A `fallbacks` list names the models that server-side fallback, a Claude API beta, tries after a safety classifier refuses a request. It holds 1 to 3 entries, and going outside that limit returns a 400 error. Entries run in order with one attempt each, after which the next entry runs. Every entry must be a permitted fallback model of the requested model. It must also differ from the requested model and from the other entries, a comparison made after aliases resolve.